A two-person team runs a restaurant-ordering assistant that reaches its menu MCP server through a tunnel. They track certificate expiry with a calendar reminder and would prefer a nightly job, provided it doesn't swap the certificate each night.

For MCP tunnels on Claude Platform (research preview), running `setup renew-cert` with `--renew-before=720h` suits that plan. The value `720h` equals 30 days, and the command is a no-op whenever more than 30 days of validity remain on the server certificate. That makes it safe to run on a fixed schedule. Their nightly job on Docker Compose can be:

```bash
docker compose run --rm setup renew-cert --output dir:/path --renew-before=720h
```

Once the remaining validity is no longer above 30 days, the run issues a new certificate signed by the stored CA, valid for `2160h` (90 days) by default. Without the flag, each run would renew.